**Q: My Claude SDK trace shows one long block for the whole request. Is there any way to see what happened on Anthropic's end, like whether a web search ate the time?**

Yes, that is what the Claude API's own OpenTelemetry spans are for. They cover the work the API performs inside a request: every model run, every server-side tool such as `web_search`, every context compaction and every Managed Agents turn. The request itself appears as a span of kind SERVER, and the steps within it appear as INTERNAL spans.

These spans are offered on the Claude API only, and you receive them by registering a destination (your backend's OTLP HTTPS endpoint and auth header) in the Console. They were in beta as of October 13, 2026.